Where TLS ends decides how Claude Code's self-hosted Agent Proxy is configured, and exactly one of two setups should be chosen. If a load balancer or another proxy sits in front and terminates TLS, change `SELF_HOSTED_AGENT_PROXY_TLS_TERMINATED_IN_FRONT` from its default of `false` to `true`. If the Agent Proxy's own listener handles TLS, give it a certificate and that certificate's private key together, through `SELF_HOSTED_AGENT_PROXY_TLS_CERT_FILE` and `SELF_HOSTED_AGENT_PROXY_TLS_KEY_FILE`.

```bash
# TLS in front of the proxy; leave the certificate and key variables unset
export SELF_HOSTED_AGENT_PROXY_TLS_TERMINATED_IN_FRONT=true
```